A profile edit in Anthropic's ip-legal plugin changes what other commands do, and Claude is told to explain how. When a license becomes a ship-blocker, `/oss-review` "will fail reviews that include this license rather than warning." When enforcement posture drops from aggressive to middle, ambiguous cases in `/cease-desist` get cure-letter drafts first, not an immediate cease-and-desist letter. When a new trademark watch class is added, it shows up in `/portfolio` watch reports, and `/infringement-triage` routes findings for that class. These three examples come from the `/ip-legal:customize` skill in the claude-for-legal GitHub repository.